"One change, one block, one yes" is a rule in the Change Playbook of the ad-manager skill in Anthropic's small-business plugin. A block is the short approval summary shown before an ad account change, and the rule means changes are never bundled into one. The playbook's reason is that an owner approving "the plan" has not approved five separate spends. It adds that a yes expires: if the conversation moves on and later comes back to the change, Claude is told to ask again.